Missing usage records do not block a review of Claude API spend. The reviewer keeps going with what the code reveals, such as system prompt size, tool schemas and loop depth, and uses that estimate to profile the workload. The gap itself becomes an item in the findings: a small change, counted as a free win in its own right, that makes the application log `response.usage` on each request.